A backend developer keeps two personal checklists, one for writing requests to Claude and another for reviewing its answers. The lists have grown separately, and things he asks for often go unchecked later.

The AI Fluency Framework, taught on Claude Academy, lines the two activities up. Description (telling Claude what you need) and Discernment (evaluating what you receive) each have the same three parts: Product, Process and Performance. Product concerns the output itself. Process concerns how Claude approaches the task. Performance concerns how Claude behaves and engages with you. The developer can merge his lists into three rows. In each row he writes what he asked for, such as a migration script, a stated order of steps, or concise replies, and then evaluates the matching part of Claude's response.